The tool-calling loop in the Anthropic Go SDK repeats `client.Messages.New` until Claude's reply requests no tools. Each pass records the reply, gathers one result per `anthropic.ToolUseBlock`, and sends all results in one user message. `runTool` stands for application code that returns the tool's output as a string:

```go
for {
	message, err := client.Messages.New(context.TODO(), anthropic.MessageNewParams{
		Model:     anthropic.ModelClaudeOpus5_6,
		MaxTokens: 1024,
		Messages:  messages,
		Tools:     tools,
	})
	if err != nil {
		panic(err)
	}
	messages = append(messages, message.ToParam())
	toolResults := []anthropic.ContentBlockParamUnion{}
	for _, block := range message.Content {
		switch variant := block.AsAny().(type) {
		case anthropic.ToolUseBlock:
			toolResults = append(toolResults, anthropic.NewToolResultBlock(block.ID, runTool(variant), false))
		}
	}
	if len(toolResults) == 0 {
		break
	}
	messages = append(messages, anthropic.NewUserMessage(toolResults...))
}
```